Legacy ZDR is the setting of the one exception to a rule about Claude Managed Agents (beta): the feature is not eligible for zero data retention (ZDR), except for self-hosted Managed Agents under Legacy ZDR. Sessions in Managed Agents are stateful resources, and a session's transcript persists until you delete it.